**Outgrew my one-command Claude Code plugin. How do I add more?**

The minimal plugin example in the plugin-structure skill of Anthropic's plugin-dev plugin gives four ways to extend a plugin like its hello-world sample. To get additional commands, create more `.md` files in the `commands/` directory. To describe the plugin more fully, update `plugin.json`, the manifest in `.claude-plugin/`, with version, description and author. For agents, make an `agents/` directory and put agent definitions in it. For event handling, create the file `hooks/hooks.json`. The hello-world sample starts with none of these additions, only a manifest containing `name` and a single command file.